Several paid rounds into improving a Claude API prompt against an eval, a team can learn that the score was never able to register the change they wanted. Nothing needs to be broken for this to happen; well-chosen cases, a working harness, clean metrics and an accurate grader do not guarantee enough resolution. The cheap way to avoid it is to ask early whether the eval can detect the effect, once ahead of the first full run and once more before iterative optimization (hillclimbing) begins. That question is the detection power check.